A paragraph that breaks off mid-sentence is merely short, while a tool call that breaks off mid-argument could trigger an action on partial data. The streaming beta tool runner in the Claude TypeScript SDK calls for treating these cases separately. Cut-off text is just returned to the caller. A cut-off turn carrying a tool call has to be halted by the application before its tools run. Telling them apart takes two checks after `finalMessage()`: whether `message.content` includes a `tool_use` block, and whether `stop_reason` is anything other than `tool_use` or `pause_turn`.